A contractor named Tomás is writing a cleanup script for a marketing agency. His notes list the agency's Claude agents on Amazon Bedrock by friendly names such as "My First Agent", and he is unsure what to pass when retiring one.

The beta Archive Agent endpoint of Claude Managed Agents on Amazon Bedrock identifies its target through a single path parameter, `agent_id`. This is a string holding the unique identifier of the agent to archive, so Tomás needs the ID rather than the display name. An agent object carries both values separately: `name` might be `My First Agent`, while `id` looks like `agent_011CZkYpogX7uDKUyvBTophP`. He puts the ID into the URL path:

```
POST /anthropic/v1/agents/agent_011CZkYpogX7uDKUyvBTophP/archive
```

His script therefore loops over a list of agent IDs and builds one such path for each agent to be archived.